**We want to lift the spending cap on a scheduled agent during a busy month, then restore it. Do we have to recreate the deployment?**

You don't need to recreate it. On a Claude Managed Agents scheduled deployment (beta), `budget` is accepted on both create and update. Sending `budget: null` in an update clears the cap, and a cleared budget can be re-added in a later update. To restore it, send the usual object again, for example `{"type": "limit", "max_list_cost": {"amount": "1500", "currency": "USD"}}`, where the amount is a cents string ($15 here).

These update rules belong to deployments and differ from a session's budget rules, so don't assume they carry over. Each change takes effect from the next fired session.